The Exa Deep Research plugin, according to its listing in the Claude marketplace, "Provides MCP tools and research skills for comprehensive web search, people discovery, company research, academic papers, and more." MCP stands for Model Context Protocol. The listing names four areas explicitly (general web search, finding people, researching companies and academic papers), and its closing words "and more" indicate that the list is not exhaustive.